**Q: Our Claude Desktop on 3P profile still has `coworkTabEnabled`. I figured a deprecated key just keeps working quietly, so we can leave it alone, right?**

Not safely. `coworkTabEnabled` ("Allow tasks") is accepted until December 17, 2026, and `desktopHome` replaces it. If the old key is still present after that date, releases that follow 4.4212 and its hot fixes ignore it, while earlier releases go on reading it.

On the releases that ignore it, two things change. People who had only Code will get the Claude tab too, unless `desktopHome` is set to off. Also, a device profile that holds nothing but settings past their deprecation date has no effect at all, as if it had never been installed. Move to `desktopHome` before the date.